**Q: Someone told me a Claude orchestrator "halves your cost". True across the board?**

No, the figure comes with conditions. An orchestrator is a frontier Claude model that plans and hands bulk work to cheaper worker models, and Anthropic's measurements differ by workload:

- **Work larger than any context window:** it cost about half as much as the frontier model working solo, but it scored lower.
- **Routine search work:** it acted as tail insurance, at about half the average cost and less still on the most expensive tasks.
- **The harder full search set:** that advantage reversed.

So the halving is real in two measured settings, costs score in one of them, and did not survive harder search problems. Treat these numbers as directional and measure cost per completed task and quality on your own traffic.